Right now, a firmware shop's reviewing agent writes "please run the tests" in its replies, and a script searches the text for that phrase. The developer wants a structured call that carries the file path.

A custom tool in Claude Managed Agents does this. It is one entry in the `tools` list passed to the Python SDK's `client.beta.agents.create`, with a name, a description and a JSON `input_schema`:

```python
run_tests_tool = {
    "type": "custom",
    "name": "run_tests",
    "description": "Run the test suite",
    "input_schema": {
        "type": "object",
        "properties": {
            "test_path": {"type": "string", "description": "Path to test file"}
        },
        "required": ["test_path"],
    },
    "permission_policy": {"type": "auto"},
}
```

The `permission_policy` key sits directly on the custom entry, whereas the built-in toolset keeps its policy inside `default_config`. Invocations appear on the session's event stream as `agent.custom_tool_use` events carrying the tool's `name` and `input`. Under the `auto` policy a call can pause for approval; when nobody is watching the run, the answer should be `deny`.